**Browser sign-in for a plugin's MCP server without extra configuration**

A Claude Code plugin author who wants users to sign in through the browser the first time they use a Model Context Protocol (MCP) server can leave authentication settings out of the configuration. An entry such as `"type": "sse"` with `"url": "https://mcp.example.com/sse"` is sufficient, since Claude Code runs the flow automatically. The mcp-integration skill in plugin-dev presents this as its OAuth pattern, which applies to Server-Sent Events (SSE) and HTTP servers.